While designing a tabletop-campaign planner, a developer sketches a feature that replaces a renamed character's old name throughout the chat history. A teammate recalls that rewriting history can break requests but can't say why, and the developer wants the reasoning before committing to a design.

The Claude Platform topic to read is preserved thinking. The "Preserved thinking" page, at https://platform.claude.com/docs/en/build-with-claude/preserved-thinking, explains why editing earlier turns can return a 400 error when an application sends Claude's thinking blocks back.

It bears on this planner because the app runs on Claude Opus 5.6 (`claude-opus-5-6`), where adaptive thinking is always on and its depth is controlled with the effort parameter. If the planner returns thinking blocks with the conversation, the rename feature is an edit to earlier turns, which is the case that page addresses. Reading it first lets the developer shape the feature around that error.